`allowed_inference_geos`, the workspace's list of permitted inference geographies, affects existing agents in Claude Managed Agents (beta) when it changes. If the revised list no longer allows an agent's `inference_geo` pin, new sessions can't be created from that agent, and sessions already running refuse further turns. A pin that was permitted on the day it was set gets no exemption, because workspaces rely on these checks for compliance and data residency.